**Raising exceptions from Claude tools with no manual error wrapping**

A hand-written Claude API agent catches each tool's exceptions, packages outputs into `tool_result` blocks (the blocks that return outcomes to Claude), and appends messages to the history. All three chores can be delegated to the SDK, so that a Python tool function holds only its own logic, including plain checks like this one:

```python
if attendees and len(attendees) > 10:
    raise ValueError("Too many attendees (max 10)")
```

Wrapping such an error, formatting results and managing the conversation all happen inside the tool runner, which the Anthropic Python SDK exposes in its beta namespace as `client.beta.messages.tool_runner()`.